Dmitri's home-made Ruby assistant runs only the first action Claude asks for and drops the rest, and its follow-up request leaves out the tool list. The Ruby client in the Model Context Protocol (MCP) "Build an MCP client" tutorial shows the full pattern. In each turn it executes every tool call Claude requested, through the MCP server, using `@mcp_client.call_tool`. It then sends back the assistant turn and all the tool results, with the tools attached again. A turn's `tool_result` blocks travel in one user message, each with its `tool_use_id` and `is_error`. A helper passes the tools on every call:

```ruby
def chat(messages, tools)
  anthropic_client.messages.create(
    model: ANTHROPIC_MODEL,
    max_tokens: MAX_TOKENS,
    messages: messages,
    tools: tools
  )
end
```

When replaying the assistant turn, thinking blocks must go back unchanged, signature included, or the API rejects the follow-up request.